Midpage Legal Research is presented in its Claude marketplace listing as a basis for legal drafting as well as research. According to that listing, the research done through the plugin can be used to develop arguments and to draft briefs, motions and legal memoranda "grounded in primary law." The listing also notes that a Midpage account is required.